**The 10,000-patient limit of manual chart review**

Ten thousand patients is the number used to illustrate where manual chart review breaks down: a clinician can spend hours in charts and find causes for concern, but cannot repeat that across 10,000 people. The point supports a claim that an AI screening system should be understood as amplifying clinicians' judgment, with no replacement of it. The claim comes from Justin Norden, speaking about the Claude-powered platform of Qualified Health, the company he founded.